An answer about the Claude API that was drawn from a cached copy of the documentation, for example the claude-api skill's language-specific files, can lag behind the platform. Anyone relying on such an answer should know its cache date and treat it as possibly outdated. To confirm it against current information, check the live Claude Platform documentation on platform.claude.com or the Anthropic SDK repositories on GitHub directly.